How does a PHP client spot the tool calls that need its verdict among everything a Claude Managed Agents session streams? It tests two things per event with the beta SDK. The type must be `agent.tool_use` or `agent.mcp_tool_use`, so that MCP tool calls are not overlooked, and the permission outcome must equal `'ask'`. That outcome lives in the `evaluatedPermission` property.

```php
$isToolUse = $event->type === 'agent.tool_use'
    || $event->type === 'agent.mcp_tool_use';
$paused = $isToolUse && $event->evaluatedPermission === 'ask';
```